At the minimum level of security Anthropic describes for AI agents, an agent holds only the static permissions its tasks require, much as under role-based access control (RBAC). The boundaries of its role are fixed when it is deployed. Periodic reviews then certify the permissions and strip out any that go unused. Anthropic's guide "Zero Trust for AI agents" lists this practice as static least-privilege roles per agent function, the Foundation tier of privilege scoping.